**Design note: delivery indicators for a chat UI on Claude Managed Agents (TypeScript)**

Our interface renders a user's message optimistically, meaning that it appears on screen before the server confirms anything, and then shows whether the agent has picked it up. The signal is `processed_at` on events from the session stream opened with `client.beta.sessions.events.stream(session.id)`.

**State transitions.** A `user.message` has a `null` `processed_at` while it is queued behind earlier events and a timestamp once the agent has processed it, so we expect to see that one event two times. The stream loop maps each sighting to a callback of ours:

```ts
for await (const event of stream) {
  if (event.type === 'user.message') {
    if (event.processed_at == null) onQueued(event.id)
    else onProcessed(event.id, event.processed_at)
  }
}
```

**Linking bubbles to IDs.** The server assigns `event.id`, and tying it to the locally drawn message is left to each application. The usual options are reading the return value of `events.send()` or matching in first-in, first-out (FIFO) order, where the oldest unmatched local message pairs with the next server event.

**No mandatory queued step.** The same indicator will cover other events we send, so `onProcessed` must work without an earlier `onQueued`. The types `user.tool_result`, `user.custom_tool_result` and `user.define_outcome` are processed on receipt and come back already timestamped. If we required a `null` sighting first, their indicators would never clear, so a populated value on first sighting counts as acknowledged immediately.